`debug-model` is a slash command in the financial-analysis vertical plugin of Claude for Financial Services, Anthropic's GitHub repository anthropics/financial-services. It debugs and audits a financial model for errors, and its argument is the path to an .xlsx model file. The command is defined in `plugins/vertical-plugins/financial-analysis/commands/debug-model.md`, whose frontmatter reads:

```
---
description: Debug and audit a financial model for errors
argument-hint: "[path to .xlsx model file]"
---
```